Mei-Ling is starting a fresh internal tool for managing her startup's MCP tunnels. A colleague pastes her a snippet from last spring that posts to `/v1/organizations/tunnels/{tunnel_id}/rotate_token` and suggests copying it as a starting point.

That path belongs to the Claude Admin API and is deprecated, with removal planned after a migration window. Since Mei-Ling has no existing integration to preserve, she should build on `/v1/tunnels` on the Claude API, which supersedes it.

Two things identify a request to the newer interface. The first is the beta header:

```
anthropic-beta: mcp-tunnels-2026-06-22
```

The second is the credential, a WIF token carrying the `workspace:manage_tunnels` scope. Her colleague's snippet uses the older pairing, the `mcp-tunnels-2026-05-19` header with the `org:manage_tunnels` scope, which is meant for existing integrations and lasts only through the migration window.